**Landing in agent view when you type `claude`**

If you would rather see your background sessions than a blank conversation when Claude Code starts, a configuration switch does that. Start a regular `claude` session, run `/config`, and turn on **Open agents view by default**. Then leave that session and launch Claude Code with no arguments:

```bash
claude
```

Agent view, which is in research preview, comes up in place of a fresh conversation. The key behind that menu item is `defaultToAgentsView`, so typing `/config defaultToAgentsView=true` has the same effect and skips the menu.